**Question:** Cluster A's CA expires in June and cluster B's in December, both on one Claude Enterprise MCP tunnel. No free CA slot. What goes, and when does it return?

**Answer:** When two clusters or first hosts each use one of the tunnel's two certificate authorities (CAs), you free a slot by removing the install whose CA expired or expires first. Here that's cluster A. For an install with hosts added to it, remove those hosts before the install.

The timing of its return depends on the remaining CA. If cluster B's CA needs no replacement, add cluster A again and you're finished. If it does need replacing, add cluster A only after the last step of that procedure, because a new CA would take the room that the procedure needs.